Samira administers a shared codebase and watches Claude Code sessions closely so that she can interrupt anything unwise. She would prefer a script that inspects each action in advance and refuses the bad ones.

A `PreToolUse` hook gives her that checkpoint. Hooks are commands that Claude Code runs at specific points in its lifecycle, and a hook on the `PreToolUse` event can block a tool call before it executes. The hook receives the tool name and the tool's input as JSON on stdin, so Samira's script can read what Claude is about to do.

The script's exit code determines the outcome. Exit code 0 lets the call proceed normally, exit code 2 blocks it, and any other exit code is a non-blocking error that stops nothing. Samira registers the script as the command of a `PreToolUse` hook in `settings.json`.